**Learning of skipped webhook events before the next refresh**

MCP webhook subscriptions are refreshed by the client under a TTL, and a gap (skipped events) can happen between two refreshes. To report it promptly, a server implementing the Events extension (SEP-3415, created 2026-10-05) POSTs a control envelope that carries the new stream position:

```json
{"type":"gap","cursor":"<fresh>"}
```

The other place a webhook client sees a gap is the subscribe or refresh response from `events/subscribe`, where a fresh cursor is paired with the `truncated` flag:

```
{id, refreshBefore, cursor:<fresh>, truncated:true, ...}
```